**What do I need to pass to look up one specific batch in the Claude Message Batches API?**

Only its ID, as far as path parameters go. The Retrieve a Message Batch endpoint has a single path parameter, `message_batch_id`, a string holding the ID of the Message Batch. An ID looks like `msgbatch_013Zva2CMHLNnXjNJJKqJ2EF`, and it is placed at the end of the path `/v1/messages/batches/{message_batch_id}` in a GET request:

```bash
curl https://api.anthropic.com/v1/messages/batches/msgbatch_013Zva2CMHLNnXjNJJKqJ2EF \
    -H 'anthropic-version: 2026-10-21' \
    -H "Authorization: Bearer $ANTHROPIC_API_KEY"
```

The `BetaMessageBatch` object that comes back carries the batch's ID in its `id` field. Apart from the ID, this call to the Claude API sends the version header and your API key as a bearer token.